An email-triage startup sees server errors now and then when renewing customers' Claude tokens. Its rule is "any 5xx: sleep, then retry", which assumes that the failed call changed nothing.

That assumption mostly fails for Linked billing, the Claude Platform OAuth beta feature with per-customer credentials. A `5xx` from `auth.claude.com` can follow a refresh that already replaced the refresh token. Anthropic's Python refresh sample treats each one as lost, with a single exception: a `503` refusal carrying both a `retry-after` header and `"type": "error"` at the top level of the JSON body.

```python
def is_lost(response: httpx2.Response) -> bool:
    if response.status_code < 500:
        return False
    refused = (
        response.status_code == 503
        and error_body(response).get("type") == "error"
        and "retry-after" in response.headers
    )
    return not refused
```

`error_body` returns the parsed JSON object, or `{}`. A refusal revokes nothing, so wait at least as long as `retry-after` says and resend. A `503` missing either mark counts as lost.